Before a planning meeting, a technical lead at an insurance brokerage must split a shared-browsing feature into tickets. She wants to know which pieces the backend creates and which one comes first, so that the work is scheduled in a sensible sequence.

The Zoom plugin's "Two Roles Pattern" guide for Zoom Cobrowse, in Anthropic's knowledge-work-plugins repository, says most real implementations create three objects in this order:

1. A customer session record, kept on the server.
2. A customer token with `role_type=1`.
3. An agent token with `role_type=2`.

The session record includes the generated PIN. The customer's browser SDK uses the customer token to start or share the session, and the agent token is created only after PIN validation. The guide presents this sequence as what is usually created, so she can order her three tickets the same way.